**What a trademark triage hands to the attorney**

An attorney deciding what to do about a possibly confusing mark needs to see which factors favor each side and what step fits the practice's own approach to enforcement. To meet that need without reaching a verdict, the output lays the factors out in a table with their direction, carries a "not a finding" line in place of a conclusion, and closes by suggesting a route consistent with the enforcement posture recorded in the practice profile. This is the prescribed output of trademark mode in `/ip-legal:infringement-triage`, part of Anthropic's claude-for-legal repository.